On Friday afternoon an architect's specification document stops partway, and the firm's drafting tool stores what it needs to continue. On Monday a colleague, whose login uses a different Claude API workspace, tries to finish it.

Two rules of Resumable Messages (beta, header `resumption-2026-10-08`) stand in the way. The resumption token, which a resuming request sends to continue the stopped turn, expires 24 hours after the response that returned it. It also works only for the organization and workspace that received it.

The tool should record the response time and the workspace with each token, resume within 24 hours, and send the resuming request from that same workspace. On Amazon Bedrock the AWS account takes the place of organization and workspace. An `available_on_other_model` token is stricter: it lasts 5 minutes and is also bound to the platform.